The Zoho WorkDrive MCP connector can create, update, move and share files and folders, but only when it has the required permissions. Its Claude marketplace listing states the condition directly: "With the required permissions, it can create, update, move, and share files and folders." These four actions let an AI assistant change and share content in WorkDrive through natural-language requests.